An administrator who wants to delete a Claude Tag Bundle, or to change which connectors it includes, has to do so in claude.ai, because the Claude API offers neither action. The API, whose Claude Tag endpoints are in beta, does support creating a Bundle and editing one, and claude.ai supports both as well. Bundle is the term for a named set of access for Claude in Slack.